**Decision Guide: Using IDC's Claude Code Brief in an Evaluation**

*Is the brief aimed at you?* The IDC Business Value Solution Brief for Claude Code, which Anthropic sponsored, was written for leaders in technology, engineering, and finance. It addresses two decisions that they face: where agentic coding fits in the organization, and what to measure during adoption.

*If the question is where Claude Code fits,* look at how the four U.S. organizations in the study allocated work. They assigned Claude Code a larger share of the routine tasks in the software development life cycle. Their employees retained product direction, prioritization, compliance decisions, and other critical work. The study lists product direction, prioritization, and compliance among the places where human judgment still matters most.

*If the question is what to measure,* Anthropic offered the study as a reference point for an organization's own evaluations and suggested testing its assumptions against the organization's own numbers. In its article of December 3, 2026, Anthropic named three tools for that check, two of them with a condition attached:

- The Claude Code analytics dashboard, along with its Value tab.
- Contribution metrics, which were in beta.
- Smart reports, which are for eligible Claude Enterprise customers.

An organization that is not an eligible Claude Enterprise customer would therefore look to the first two tools on that list, bearing in mind the beta status of contribution metrics.